A prompt that formats documents has to know which document it is working on. On an MCP (Model Context Protocol) server written in Python, that information arrives through a parameter of the function that defines the prompt, and the value is then inserted into the prompt's text. For the formatting case, the parameter is `doc_id` and the prompt function is `format_document`:

```python
def format_document(doc_id: str):
    # The doc_id gets interpolated into the prompt
```